An engineer on a newsroom's tools team has worked through Anthropic's "Summarization with Claude" tutorial notebook. Her editor asks how they would check whether the summaries are any good, so she wants to know what tool the guide's tests rely on and where the steps for running them are written down.

The guide, found in the `capabilities/summarization` directory of the GitHub repository anthropics/claude-cookbooks, comes with evaluation scripts. These scripts are in the `evaluation/` folder, and the tool they use is Promptfoo. The directory's top-level README does not spell out the evaluation steps. It points readers to a separate file, `evaluation/README.md`, for the instructions. From the root of the repository, the full path to that file is:

```
capabilities/summarization/evaluation/README.md
```

She should open that file and follow it to use the Promptfoo scripts.